**Filling in a feature table: where does citations stand on ZDR?**

*I'm writing up a comparison of Claude API features, with one column for zero data retention. Can I put a plain "yes" in the citations row?*

Put "yes" with a footnote. Citations, the Claude API feature that returns the exact document passages supporting Claude's claims, is eligible for zero data retention (ZDR). The eligibility has a condition attached: restrictions apply to Covered Models. A bare "yes" would drop that exception, so an accurate cell reads "Eligible; restrictions apply to Covered Models." Anyone relying on your table should check whether the model they call is a Covered Model before assuming the eligibility holds without limits.